**The Grasp Plugin for Claude: An Overview**

Grasp is a plugin listed in the Claude marketplace. It supplies deal-work workflows, which run on Grasp's own tools for company lookup, table creation, import, buyers, transactions, table enrichment, contacts and market research. Its listing names six skills, each with a description of the kind of task that calls for it:

1. company-lookup
2. competitive-mapping
3. creating-tables
4. finding-contacts
5. monitoring
6. screening-and-shortlisting

Two of these skills show how widely the scope of a request can vary. The first concerns one company, and the second concerns a whole market.

The company-lookup skill applies when the current task is to resolve, validate or analyze one specific company in Grasp. That company may be a named target, a buyer, a reference company or a sample company. What defines the task is its focus on understanding that single company.

The competitive-mapping skill looks at an industry within a geography and shows how it splits into archetypes. Its trigger depends on the user's intent, and there are two routes to it. Either the user explicitly asks for a competitive map of a market, or the user makes a broad market request and chooses a competitive map for it.

A request to validate one named buyer therefore belongs to company-lookup, while an explicit request to map the competition in an industry and geography belongs to competitive-mapping.